Every number in a claude-for-manufacturing report is supposed to state where it came from. When a skill pulls a figure directly from a raw export, the file and row travel with it. When the figure comes from the consolidated dataset built by `data-consolidate`, the origin is already on the tab: one column names the system, and another gives the file and row or the connector record ID. Those columns are `source_system` and `source_ref`.